Summarized thinking, the `display: "summarized"` setting of the Claude Messages API's `thinking` parameter, streams on different schedules depending on the model. Some models send the summary while they think. Claude Opus 5.6 and Claude Sonnet 5.6 send it once the reasoning has ended, which puts a pause in front of it. Should any `thinking_delta` events (the deltas that carry thinking text) show up during that wait, they are empty.